Aaliyah Joshi wants to tuck her Claude Code session away and start on something else while her pull request waits for review. She types `/background`, and the session stays where it is with the message `A watch is on`.

This is intended. A watch, meaning Claude's continued work on a pull request after `/ship` or `/steward`, keeps Claude Code from moving the session to the background. Pressing `←` gets the same refusal. The wording can also be `The watch's limits still hold` or `/ship is still starting`, with an equivalent line for `/steward`.

The message names a step that has to come first, such as typing `/steward stop`. Aaliyah should know that this command ends the watch, so Claude stops following up on the pull request. After taking the named step, she can move the session.